Rafael administers repositories for a city library network. A colleague moved the weekly security scan to a different day, the change landed through an automated merge queue, and the scheduled job has failed since.

The likely cause is who GitHub treats as running the schedule. GitHub usually runs a scheduled workflow as whoever last changed its `cron` line. If that is an app, such as a merge queue, the Claude Security scheduled scan job fails unless the `allowed_bots` input names that app.

Rafael opens `.github/workflows/claude-security-scheduled.yml` and uncomments the input that the sample provides:

```yaml
      - uses: anthropics/claude-plugins-official/plugins/claude-security
        with:
          anthropic_api_key: ${{ secrets.ANTHROPIC_API_KEY }}
          model: opus
          allowed_bots: github-merge-queue[bot]
```

The value here names the merge queue. If a different app last changed the `cron` line, the input has to name that app.